**Named outsiders or anyone with the link**

To give particular people outside the organization access to a single Claude artifact, users need email invitations, which Education and K-12 organizations can't use. To publish an artifact that any outsider holding the link can open, they need external sharing. Admins on Team and Enterprise plans control the two through separate settings.